# Drawing a mod's interface inside a test

A Claude Code mod is a plugin whose hooks respond to events, and its `ui.render` hook draws interface elements at places called render sites. Tests for a mod are TypeScript files ending in `.test.ts`. They import `claude-code/testing` and run with `claude plugin test`, with no session, sign-in, or network.

The call that draws a render site in a test is `$.ui.mount`. It sends the site through the mod's own `ui.render` hook and gives back a handle, whose methods press the drawn elements, type into them, and find them.

The argument stands in for what Claude Code would hand to the hook. For a pane belonging to a mod named `hello-tabs`, it looks like this:

```typescript
const PANE = {
  plugin: 'hello-tabs',
  component: 'Pane',
  requestId: 'hello-tabs',
  viewport: { columns: 100, rows: 30 },
  props: {
    title: 'Hello tabs',
    isFocused: true,
    bodyColumns: 60,
    placement: 'inline',
    scroll: { offset: 0, bodyRows: 10 },
    view: {},
  },
} as const
```

Fill `props` with the values Claude Code would pass for the site being drawn. The type declarations list the props of each site.

One field is still missing from `PANE`. The `surface` field names the app to draw for, such as `'terminal'` or `'desktop'` for the Desktop app, and it is added at the call:

```typescript
const ui = await $.ui.mount({ ...PANE, surface: 'terminal' })
await ui.press({ key: 'tab-two' })
```

Leaving `surface` out of the constant lets a single test loop over several apps with the same description of the pane.

Two rules hold for the handle. Its methods address an element by the `key` the mod assigned to it, so `'tab-two'` above has to match a key in the mod's code. Each method also resolves only after the mod's handler has finished, which means an assertion on the following line sees the result.